**Q: Since updating a federation issuer in the Claude API is a partial update, I assume I can send one nested field inside `jwks` and the rest gets merged with what's already there?**

That assumption is wrong for `jwks`. The beta Update Federation Issuer endpoint, `POST /v1/organizations/federation_issuers/{federation_issuer_id}`, is partial at the level of its body parameters, meaning you can leave `jwks` out altogether. When you do include it, though, it replaces the entire JWKS configuration (the setup that determines the issuer's signing keys) in one step, with no merging. Send the complete configuration you want the issuer to have. The value takes one of three shapes: `BetaJWKSDiscovery`, `BetaJWKSExplicitURL` or `BetaJWKSInline`. The request needs an OAuth access token with the `org:admin` scope.